**Q: What gates picking a customer's bucket for a workspace in the Claude Console, and who triggers it?**

A passing **Test setup**, and you trigger it. Once your customer confirms that they ran the setup for their Enterprise Frontier Safeguards (EFS) bucket, click **Test setup** in the Claude Console. If the dialog box has been closed in the meantime, click **Finish setup** beside the bucket first. Until the test passes, you can't select the bucket for a workspace. For Google Cloud Storage, allow 10 minutes after the customer's confirmation before testing so that the grants take effect.